**One teammate's login fails with an address mismatch**

Everyone on Noor's team signs in to the company's inventory service from Claude Code without trouble, except one engineer, whose attempt is rejected with a redirect URI mismatch. The registered address and port look right.

The engineer's version is worth checking. The inventory service is an MCP (Model Context Protocol) server using OAuth, and the redirect URI is the address the browser returns to after login. Claude Code v2.1.229 sent `http://127.0.0.1:PORT/callback` instead of `http://localhost:PORT/callback`. Servers that exact-match the registered redirect URI rejected the sign-in for that reason. Claude Code v2.1.231 restored the `localhost` form.

Someone on v2.1.229 can recover in either of two ways. The engineer can upgrade Claude Code, or Noor can temporarily add the `http://127.0.0.1:PORT/callback` form to the server's registered redirect URIs.